**I never send a resumption token; I let server-side fallback pick up refusals. So the `fallback` block rules don't concern me, correct?**

They do concern you whenever the request enables Resumable Messages, the Claude API beta behind the `resumption-2026-10-08` header. The rules cover two routes. One is a retry on another model with `resumption.token` in which that model takes over the turn. The other is a server-side fallback. On either route:

- Refused-output text with no tool result after it is started again after the `fallback` block. Hide the earlier copy but keep it in `messages`.
- Complete blocks go back as received, with the beta header on later requests.
- A tool call without a result before the `fallback` block in the same `assistant` message is skipped, and you don't run it.